**Design review: a Claude Managed Agents deployment on Claude Models on Google Cloud (Anthropic managed)**

*Proposal under review.* A team wants to run Claude Managed Agents sessions through Claude Models on Google Cloud (Anthropic managed), the Anthropic-operated Claude API reached from a Google Cloud project. The plan uses self-hosted sandboxes (beta) driven by the Python SDK's pre-built worker, attaches memory stores (beta) to each session, and relies on MCP tunnels and on a beta feature that is open only to selected organizations.

**Comment 1: the worker.** The pre-built self-hosted sandbox worker in the Python SDK doesn't support this offering. Changing language won't help, since the workers in the TypeScript SDK, the Go SDK, and the `ant` CLI share the limitation. Budget time to write your own worker that calls the Environments Work endpoints directly, and give it the roles and permissions listed under "IAM permissions for environments".

**Comment 2: memory.** Memory stores and self-hosted sandboxes are each available here, but not in combination. A session that needs a memory store has to run in a cloud environment. Either move those sessions to the cloud or drop the memory store from the self-hosted ones.

**Comment 3: MCP tunnels.** These aren't available on this offering, so remove them from the design. The MCP connector (beta) is a different feature and is available. Linked billing (beta), workload authorization grants (beta), and signing in with Claude (beta) are unsupported as well; an app that needs signing in with Claude must be created in an organization on the first-party Claude API.

**Comment 4: restricted beta.** The plan assumes that the company's existing organization covers access. The Anthropic organization created by Google Cloud setup needs access of its own.